The author of a car-maintenance chatbot keeps a lookup table that maps each known incompatible feature to a fix. It breaks twice in a week: once the key is missing, and once it holds a value the table has never seen. The chatbot uses message threads, the Claude Messages API beta (header `message-threads-2026-08-12`) that stores a conversation on the server, and the failure is the 400 `thread_unsupported_request`. Its `error.details.unsupported` field is optional. When present, it names the feature that the thread can't take, and removing that feature fixes the request. Sending the request without `thread`, as an ordinary full-conversation call, is the other fix. An unrecognized `unsupported` value should be treated as "send without `thread`", so that path makes a sound default branch for the table, and it also serves when the field is absent.